**Q: Our repo is private, so I was going to hardcode the Enterprise Admin key in our Claude plugin sync script. It's tied to its creator's account anyway, right?**

It isn't. An Enterprise Admin API key for the Claude Enterprise Plugins API belongs to the organization, and it goes on working after its creator leaves. Keep it out of source control and don't share it.

Anthropic's examples supply the key through the `ANTHROPIC_API_KEY` environment variable, so nothing secret appears in the file. With the Python SDK:

```python
import anthropic

client = anthropic.Anthropic()  # key comes from ANTHROPIC_API_KEY

plugins = client.organization.plugins.list(owner_type="organization", limit=20)
```

Set the variable in the environment where the script runs, and commit only the code.